**Q: First time with Anthropic's Python SDK admin calls. How do I tell Anthropic about my planned Cloud Storage bucket, and what should I save from the result?**

Call `client.beta.organization.external_storage.create()`. It registers a Google Cloud bucket for customer-owned storage, a feature of Enterprise Frontier Safeguards (beta). Pass a `display_name` and a `provider_config` dict with four keys: `type` (always `"gcp"` here), `project_number`, `bucket_name` and `region`.

```python
import anthropic

client = anthropic.Anthropic()

storage = client.beta.organization.external_storage.create(
    display_name="Claude retention",
    provider_config={
        "type": "gcp",
        "project_number": "123456789012",
        "bucket_name": "acme-claude-retention",
        "region": "us-east5",
    },
)

print(f"id: {storage.id}")
```

The call returns an External Storage, Anthropic's record of your bucket. Save its `id`, which looks like `estrg_01SDCCSbTxrXDpWc1phhtcfK`, because later setup steps use it.